**Q: What are the signs that an MCP tunnel in claude.ai is a research preview one? I inherited this Claude Enterprise setup with no notes.**

Open the tunnel's page in claude.ai and check three things. The page of a research preview tunnel shows a **Beta** badge, or shows **Beta token**, or has no **Connect tokens** section. Any one of these signs identifies it, so a page without the badge can still belong to a research preview tunnel if the **Connect tokens** section is missing.

If your inherited tunnel matches, read the procedure called "Upgrading from research preview" first, before you begin the Docker Compose setup for Claude Enterprise MCP tunnels.